A freelance marketer handles his own consultancy's website between client jobs. On a Monday morning he has four things to find out: which search terms to write for, what rival consultancies are doing, what Google shows for a given query today, and how his own visits and advertising costs are moving.

All four are named on the Claude marketplace listing for the OpenRush plugin. According to that listing, connecting OpenRush to Claude lets a user research keywords, analyze competitors, check live Google search results, and track their own search traffic and ad spend. The first three jobs look outward at the search market, and the last one looks at his own numbers. The way in is to connect OpenRush to Claude, starting from the "Add to Claude" button on the listing page, and then bring each question to Claude.